**Q: How does the Claude Security plugin write a report when a scan turns up dozens of findings? All in one go?**

Not past twenty. The report spec of the Claude Security plugin for Claude Code has any `CLAUDE-SECURITY-RESULTS.md` with more than twenty findings written in batches. A single call holding every finding can exceed the model's output limit, and a Write call cut off at that limit is refused whole.

The first Write holds the opening paragraph, the Coverage section, the first twenty findings and the "What was verified" section. Each further group of twenty findings is then added with the Edit tool, inserted above the `## What was verified` heading. A report with 45 findings, for example, takes one Write and two Edits.